**Q: How much of JSON Schema can I rely on with Claude structured outputs? I'm modelling a file listing and would love folders nested inside folders.**

The building blocks are the types object, array, string, integer, number, boolean and null, combined with `enum`, `const`, `anyOf`, `allOf` and `$ref`/`$defs`. Recursive schemas and complex array constraints are not supported, so a folder definition that refers back to itself is out. A flat array avoids the recursion. Each item can look like this:

```json
{
  "type": "object",
  "properties": {
    "path": {"type": "string"},
    "kind": {"type": "string", "enum": ["file", "folder"]}
  },
  "required": ["path", "kind"],
  "additionalProperties": false
}
```

Your code can rebuild the tree from the paths after parsing.